The files `./out/docket-report-<date>.md` and `./out/deadlines.yaml` are the outputs of the `docket-watcher` managed-agent template in Anthropic's anthropics/claude-for-legal repository. They are written by a tier kept away from raw court filings and given no connectors at all. Because this tier holds `Write` and `Edit` alongside `Read`, the README labels it the Write-holder. Its name is `tracker-writer`.